**Protecting a participant's config and API key during Agent Battle repairs**

Because a mid-session failure in Agent Battle is treated as an infrastructure problem and not a fault in the participant's agent, the person's own configuration stays unchanged during repair. That covers `AGENT["system"]` and anything else the participant edited. Their API key, held in `ANTHROPIC_API_KEY`, must never have its value echoed into the chat. Both rules are instructions to Claude in the "Don't" list of the `cwc-fix` command in anthropics/cwc-workshops.